An operations analyst at a family office copies formulas down a peer table and watches the header reference drift, while growth rates show up as 0.123 and an odd multiple goes unnoticed. Anthropic's financial-services repository addresses all three in its comps-analysis skill, which guides Claude through building comparable company spreadsheets. Header references should be absolute, so that the header row stays locked:

```
$C$6
```

Percentages should be formatted as percentages, not decimals, and applied consistently. Conditional formatting should be added so that outliers are highlighted automatically, and the skill's practical tips suggest color-coding any value more than 2 standard deviations out. With these settings, copied formulas keep pointing at the header and unusual values stand out in color.